**Which changes spread across Claude Enterprise child organizations**

Assigning a role or a spend limit in one Claude Enterprise child organization leaves its sibling organizations untouched, since each child holds its own assignments. Adding someone to a group, or resyncing identity provider groups through SCIM, reaches all children under that parent. The reason is where each thing lives: groups and SCIM sync belong to the parent organization level and are shared downward, while role and spend limit assignments are set per child.